**Our security team does defensive work and asked for Claude Mythos 5. Can any API customer just start using it, and does it cost extra?**

Access is restricted, but the price carries no premium over Claude Fable 5. Claude Mythos 5 is offered separately for defensive cybersecurity workflows, and only organizations verified through Anthropic's verification programs can use it. The Cyber Verification Program is one such program, so verification is the step your organization needs first.

Claude Mythos 5 shares the specifications and pricing of Claude Fable 5. You can therefore budget with Claude Fable 5's numbers: $10 per million input tokens and $50 per million output tokens, with a 1M-token context window and a 128K-token maximum output.